The meeting number goes into a Zoom Meeting SDK signature under the short field name `mn`. Five other fields complete the payload: `sdkKey`, `role`, `iat`, `exp` and `tokenExp`. Developers debugging a signature are told to use these fields by "Forum-Derived Top Questions (Meeting SDK)", a checklist in the meeting-sdk skill of the partner-built Zoom plugin for Claude in the knowledge-work-plugins repository.